**Worked example: tracing one assistant turn with Claude interleaved thinking**

A Python SDK agent asks `claude-opus-5-6`, "Will product MUG-7 sell out before a reorder lands?" The records are made up and the reasoning described is illustrative. `get_record` is the definition of a tool that fetches a record by ID, and every request has this form:

```python
SYSTEM = (
    "After each tool result, reflect on what it shows and "
    "plan your next step before you act."
)

response = client.messages.create(
    model="claude-opus-5-6",
    max_tokens=16000,
    thinking={"type": "adaptive", "display": "summarized"},
    system=SYSTEM,
    tools=[get_record],
    messages=messages,
)
```

The system prompt requests reflection between calls. After each request, a `while True` loop appends `response.content` as the assistant message, exits if `response.stop_reason != "tool_use"`, and otherwise returns results.

**Request 1** ends in a call for MUG-7. The loop makes one result per `tool_use` block and sends the list as a single user message:

```python
results: list[ToolResultBlockParam] = [
    {
        "type": "tool_result",
        "tool_use_id": block.id,
        "content": "stock: 140, weekly sales: 45, supplier: SUP-2",
    }
]
messages.append({"role": "user", "content": results})
```

Here `block` is the `tool_use` block being answered.

**Request 2** brings new thinking: 140 units at 45 a week last about 3 weeks. A call for SUP-2 follows, whose record gives a lead time of 4 weeks.

**Request 3** identifies a gap of about 1 week and answers yes. No tool is called, so the loop exits.

All three requests count as a single assistant turn. The fresh thinking after each result is interleaved thinking.